An event-booking startup has Claude read group inquiries and return a headcount. The developer's plain JSON schema puts a `minimum` on that number, and she assumes her TypeScript code will be warned whenever a value falls below it. She is about to delete her own range check.

She should keep it. Structured outputs on the Claude API make a response follow a JSON schema, but some constraints, `minimum` among them, are not supported by the API. Her code wraps the schema in `jsonSchemaOutputFormat()`, the Claude TypeScript SDK helper that passes a plain schema to `client.messages.parse()`. That helper doesn't validate the response, so a violation of `minimum` goes uncaught.

The SDK's Zod-based helper, `zodOutputFormat()`, differs here because it does validate the response. If she stays with `jsonSchemaOutputFormat()`, her application has to check the headcount in `response.parsed_output` itself before creating the booking.